Getting an SEO finding fixed in a site's code, with the Rampify plugin for Claude, starts with a feature spec that an AI coding tool can implement. Commits can be linked back to the spec they address. Rampify's listing in the Claude marketplace divides the roles this way: "You or your coding tool make the change; Rampify checks it with its next scan."